`"direct"` is the value that a tool's `allowed_callers` field must include before `tool_choice` can name that tool in a Claude API request. Naming a tool whose `allowed_callers` omits it returns an `invalid_request_error`. There are two fixes. Add `"direct"` to that tool's `allowed_callers`, or keep the tool as it is, remove it from `tool_choice`, and let Claude call it from code through programmatic tool calling, the feature in which Claude's scripts invoke tools inside a code execution container.